**Connecting Claude to tools beyond the life sciences set**

A research team's work also passes through general workplace platforms, and Claude has connectors for many of them, including Slack, Box, Gmail, Google Drive, Databricks and Microsoft 365. If an important tool or data source is covered by neither these nor the Claude for Life Sciences connectors, the team can set up a direct link of its own by adding a custom connector.